**Log out**, in the account menu of Claude Desktop, is how a user leaves an organization's Enterprise Admin Console configuration. That console is where Anthropic hosts the organization's Claude Desktop 3P settings, which the app downloads after the user signs in with a work account. Moving every device off the console is a separate task, which involves returning the fleet to MDM.